**`reference/finance.md` in the example BigQuery Skill**

`reference/finance.md` holds revenue metrics in an example Agent Skill named `bigquery-skill/`:

```
bigquery-skill/
  SKILL.md
  reference/
    finance.md
    sales.md
    product.md
```

`SKILL.md` is an overview that points to the reference files. `sales.md` covers pipeline data and `product.md` covers usage analytics. When a user asks about revenue, Claude reads `SKILL.md`, finds the pointer to `reference/finance.md`, and calls bash to read that file alone. The other two stay on the filesystem and consume zero context tokens until needed.